**Direct posting with a sensitivity check**

When Claude uses your personal connectors (such as your calendar or inbox) for a request in a channel, you can let it post without approving every reply. Each response still passes through a check first, and those that appear sensitive are held back for you to look over. That check is not guaranteed to catch everything. In Claude Tag, you get this behavior by choosing Allow on the prompt shown before your connectors are used.